**Q: Can my client just call `events/list` on any MCP server and see whether it works?**

No. SEP-3415, the MCP Events extension proposal created 2026-10-05, says that a client MUST NOT send `events/*` requests to a server that has not advertised the extension. Check first that the capabilities returned from `server/discover` contain the key `io.modelcontextprotocol/events` under `extensions`.

Every `events/*` request, including `events/list`, `events/poll`, `events/stream` and `events/subscribe`, is initiated by the client. If one does reach a server that doesn't offer Events, that server answers with error `-32601` (Method not found), whichever `events/*` method was called. The extension is defined for protocol revision `2026-07-28` and later.